# How to offer only remote Code environments in a third-party Claude Desktop deployment

Claude Desktop v4.23118.0, released on 2026-11-05, gave administrators of third-party (3P) deployments the keys needed to move Code sessions off the device and onto SSH hosts.

1. **Turn off local sessions.** `disableDesktopLocalSessions` was added to switch off Code sessions that run on the device, including those in WSL. Code then offers only remote environments such as SSH. Set `sshHostAllowlist` along with it.
2. **Publish the connections.** `sshConfigs`, added as a beta, lists SSH connections that everyone sees in Code's environment menu. Listing a connection there does not exempt it: each one is still checked against `sshHostAllowlist`.
3. **Know the separate WSL key.** `disableWslSessions` blocks Code sessions inside WSL and can be set only in an MDM profile. With the key unset, managed devices keep WSL sessions blocked, and nothing but a machine-wide `false` allows them.
4. **Decide on inline scripts.** The release changed HTML previews in SSH and WSL sessions to run a page's inline scripts. Setting `disableBrowserExternalNavigation` in Claude Code's managed settings keeps them off, and it also limits the Browser pane to localhost. If the managed settings file is new, add `parentSettingsBehavior: "merge"` so that Desktop's policy is kept.
5. **Tell people how waiting works.** Since this version, an SSH session holds any message that has waited more than a day for its host. The message stays above the message box until the person presses Send now. On Mac and Linux, reconnecting through a slow proxy command or jump host lets a message or Retry wait up to 90 seconds, unless the SSH config sets `ConnectTimeout`.